Within Anthropic's bio-research plugin, the Parameter Fixation Strategy reference asks scientists "What's your competitive advantage?" as one way to decide which project parameter, meaning a defining choice such as system or tool, should stay fixed. It names four places that advantage might come from: unique resource access, a rare skill combination, proprietary data or reagents, and a first-mover opportunity.